Halfway through a long code review on Claude Opus 5.6, a developer wants a different amount of reasoning for the remaining files. Rewriting the request-level `effort` would throw away the cached messages, which by then hold the whole review. The Claude API offers a route that keeps them: leave the request-level value as it is and add one more entry after the existing history.

```
"messages": [
  ...history,
  {"role": "system", "content": [], "output_config": {"effort": ...}}
]
```

This is per-message effort, beta `mid-conversation-output-config-2026-07-01`, which works only on certain models and platforms.